**Q: I disabled `type`, `key` and `hold_key`, so the model is mouse-only and can't touch the keyboard, right?**

Not quite. In the Anthropic Python SDK's computer toolset (`computer_toolset_20260801`, implemented by subclassing the beta class `BetaAbstractComputerToolset20260801`), click, scroll and drag calls can carry a `text` value. Your driver, the code that operates the desktop, still receives that value when the three keyboard tools are off, and it can press any key. Disabling those tools removes the constructor's requirement for a `confirm` approval callback, but the key presses remain possible. Keep a `confirm` callback and have it ask about any call that has `text`, using a check like this:

```py
if getattr(context.input, "text", None):
    ...  # ask a person before approving
```